402 `billing_error` is the Claude API response for a billing or payment problem, and it is not retryable. It does not cover monthly spend caps. Hitting a spend cap is reported as 429 `rate_limit_error`, the same code used for too many requests. Although a 429 is otherwise retryable, the spend-cap 429 is not. Code that watches for money-related failures needs to consider both 402 and 429.